**When the tagged and untagged replies both come out right**

You send Claude a prompt once without XML tags (angle-bracket labels around each part) and once with them, and neither reply mixes anything up. To keep testing the effect of tags on Claude Platform, move to material that is more alike. An old and a new returns policy are a good example. The step to take is trying a prompt whose parts are easier to confuse, such as two versions of one document.